The merger-model skill in Anthropic's anthropics/financial-services repository calculates pro forma earnings per share (EPS) year by year for Years 1 to 3. Pro forma net income is built from acquirer net income, target net income and four after-tax adjustments: synergies, foregone interest on cash, new debt interest and intangible amortization. The table then shows pro forma shares, pro forma EPS and the accretion/(dilution) percentage, under columns for standalone, pro forma and accretion/(dilution).